PDF documents are cited by page in the Claude API's citations feature, which ties claims in Claude's answer to locations in the documents you provide. Each citation to a PDF includes a page number range that is 1-indexed, so the first page is page 1, and the end page number is exclusive. Before Claude responds, the API extracts the PDF's text and chunks it into sentences. Only that extracted text is citable: Claude can't cite images in PDFs.